`bootstrap_expires_at` is what governs refresh for the Claude Office add-in's bootstrap endpoint, the admin-hosted HTTPS service that returns per-user JSON, so the admin controls the timing. Extension attrs, the other per-user mechanism, refresh through the token cache and lag by about one hour. Authentication also differs. Extension attrs rely passively on Entra token claims, while a bootstrap endpoint has the active duty of validating the JWT itself.